**Q: Serial or parallel? How does business-pulse fetch from its connectors?**

In parallel. Step 1 of the business-pulse skill, part of Anthropic's small-business plugin, tells Claude to dispatch all connector calls in a single parallel batch, so that tools such as QuickBooks, HubSpot and Google Calendar are attempted simultaneously. The exact mapping of which tool supplies which metric is kept in `reference/data_sources.md`. The skill rules out fetching from one tool after another and gives its reason: "Do not pull serially; latency turns a 30-second skill into a painful wait."